**File preloading and code execution charges**

File preloading means that files included in a Claude API request with the code execution tool are placed onto the sandbox container in advance. Because of this, execution time is billed for such a request even if the model never calls the tool. The rule applies under time-based billing, which covers requests that lack `web_search_20260209` or `web_fetch_20260209` (or later versions).